**Editing a scheduled task in Claude**

From the **Scheduled** page in Claude (claude.ai/scheduled-task), you can open any scheduled task and edit three things: its instructions, its cadence, and its approval mode. The cadence is how often the task runs, and the approval mode, such as Auto or Manual, governs how it handles approvals. Changing the approval mode has conditions: it is done on the web and in Claude Desktop, and only if your account has modes to choose from. Scheduled tasks require a paid plan (Pro, Max, Ultra, Team, or Enterprise).